Marta runs two Claude Code sessions side by side, one refactoring a payments module and one writing tests. The test session keeps sending notes to the refactoring session, and she wants to decide what happens to them when they arrive.

The Claude Code setting for this is `crossSessionInbound`. It controls how a session treats incoming messages, such as one that another session sends with `SendMessage`. It takes one of three strings:

* `"accept"` delivers the message to Claude.
* `"hold"` shows a notice about the message and doesn't deliver it.
* `"refuse"` discards the message.

With the key unset, which is the default, Claude Code makes the decision message by message. Marta wants the notes dropped, so she adds this to her `settings.json`:

```json
{
  "crossSessionInbound": "refuse"
}
```